**Where an MCP client finds suggested values**

After a user types "Bar" as a flight destination from JFK, a Model Context Protocol (MCP) client may receive the codes `BCN` and `BGI` to display. The client reads them from an array named `values`, which sits next to `"total": 2` and `"hasMore": false` in the excerpt below (protocol version 2026-07-28). All three fields belong to the `completion` object in the result of the `completion/complete` method.

```json
"result": {"resultType": "complete", "completion": {"values": ["BCN", "BGI"], "total": 2, "hasMore": false}, "_meta": {"io.modelcontextprotocol/serverInfo": {"name": "travel-server", "version": "1.0.0"}}}
```